**Why not ship lower effort, a budget and a cheaper Claude model in one release? They all save money.**

They all save money by giving something up. Claude API cost levers fall into two groups. Free wins, such as prompt caching, token hygiene and batch processing, reduce spend without reducing output quality. Tradeoffs begin with effort (`output_config.effort`) and budgets and continue through model choice and multi-model architectures, and every one of them exchanges capability for cost.

For that reason each tradeoff gets validated on an eval, one change at a time: make the change, measure cost and quality together, then keep it or revert it. Bundle three of them and a drop in pass rate can't be traced to its cause.